**Get Cost By Dimension and HIPAA readiness**

The Claude API's beta Get Cost By Dimension endpoint (`GET /v1/organizations/analytics/cost`) is not available to organizations with HIPAA readiness enabled. Their requests to it return a 400 error. The restriction also shapes a parent organization's report across its child organizations, because any child with HIPAA readiness enabled is left out. When a parent has child organizations and every one of them has HIPAA readiness enabled, the parent's request returns a 400 error as well.